**Seeing which host an Anthropic SDK request went to**

An application that calls Claude both directly and through a cloud platform can separate the two in its OpenTelemetry traces by host. Requests from a default Anthropic SDK client report `api.anthropic.com`, a client with another base URL reports that URL's host, and a cloud platform's client reports the platform's host. The SDK writes this string to each request span as `server.address`.